Sometimes a developer wants memory curation to concentrate on one area, such as "focus on coding-style preferences," to leave certain content as it is, or to follow one convention everywhere in the new store. In a Claude Managed Agents dream (research preview, Claude API), broad direction like this shapes the whole pipeline, from close reading through merge-or-drop decisions to the output store's layout. It is supplied in the optional `instructions` field, capitalized as `Instructions` in C# and Go.